An online furniture store counts its shopping assistant's model calls from the traces that the Claude API exports. On some days the count runs higher than the application's own log, and occasionally a call that certainly happened has no trace record.

Two delivery rules for OpenTelemetry spans explain the gap. Delivery is at least once, so a destination (the OTLP endpoint configured to receive spans) can get an identical span more than once. The fix for overcounting is to deduplicate on the pair of trace ID and span ID before summing anything.

Delivery is also best effort. A span may be lost before it reaches the destination, and the API has no way to send a lost span again. Deduplication corrects the high counts, but the store should expect that its trace data can have holes which can't be filled in later by the API.